**How to describe informed consent with the clinical-trial-protocol skill**

These steps follow Section 10.1 as laid out by clinical-trial-protocol, a skill in Anthropic's anthropics/healthcare repository. Its drafts are preliminary and do not constitute FDA or institutional review board (IRB) approval.

**1. Name the documents.** Adults receive an informed consent form (ICF), and minors under 18 years give assent. Optional consents cover future specimen/data use and genetic research.

**2. Say who obtains consent, and when.** The principal investigator or a qualified, trained designee obtains it before any study-specific procedures.

**3. Set the language and process.** Use the participant's native language at an 8th grade reading level, without jargon. Give a verbal explanation and the written ICF, allow review time (at least 24 hours if possible), answer questions, and emphasize voluntary participation and withdrawal rights.

**4. Include the key elements under 21 CFR 50.25.** These are research purpose, duration, procedures, experimental nature, risks/discomforts, benefits, alternatives, confidentiality, compensation (if applicable), voluntary participation, withdrawal rights and contact information.

**5. Record the consent.** The participant, or a legally authorized representative (LAR), signs and dates the form, as does the person obtaining consent. File the original in study records, give the participant a copy, and document the consent in the medical record.

**6. Plan for re-consent.** It is required if an amendment adds new risks. The amended ICF goes to the IRB, and currently enrolled and new participants sign it.

**7. Cite the rules.** List 21 CFR Part 50, ICH-GCP E6(R2), IRB requirements and, for US studies, HIPAA Authorization.